**Q: I'm new to budgeting. When the sample hiring report in Anthropic's cookbooks works out what a hire costs, what does it actually count?**

It sorts costs into two groups. In `hiring_decision.md`, a sample report with made-up data in the chief of staff agent folder of anthropics/claude-cookbooks, one-time costs per engineer are a recruiting fee ($30,000), onboarding ($5,000), and equipment and setup ($8,000), or $43,000 each and $129,000 for three hires. Recurring costs are listed per engineer per year: base salary ($200,000), benefits and taxes at 30% of salary ($60,000), and equity value ($20,000). The report then adds the one-time costs to one year of recurring costs, which it puts at $780,000 for three engineers, to reach a first-year total investment of $909,000.